A voice reminder app for commuters has returned the forecast to Claude and needs to know which part of the last reply to read aloud.

After receiving the tool result, Claude's final Messages API response in a tool loop carries the answer in a `text` content block, and `stop_reason` is `"end_turn"`, which ends the loop. An example from `claude-opus-5-6`:

```json
{
  "id": "msg_018gCsTGsXkYJVqYPxTgDHBU",
  "role": "assistant",
  "content": [{ "type": "text", "text": "Bring a windbreaker, sunglasses, and water." }],
  "model": "claude-opus-5-6",
  "stop_reason": "end_turn",
  "usage": { "input_tokens": 720, "output_tokens": 41 }
}
```

The app speaks the `text` value of that block. The surrounding fields are the message `id`, the `role` of `assistant`, the `model`, and `usage`, which reports `input_tokens` and `output_tokens`. This response counted 720 input tokens and 41 output tokens, and no further request is needed for the answer.